**Matching credentials to platform when deleting a memory store**

The credential in an example request for deleting a Claude memory store reveals its platform. A bearer token produced by `gcloud auth application-default print-access-token`, with project and workspace ID in the URL path, points to Google Cloud (Anthropic managed). AWS SigV4 signing plus the `x-amz-security-token` and `anthropic-workspace-id` headers points to Claude Platform on AWS. A plain `Authorization: Bearer $ANTHROPIC_API_KEY` header points to the Claude API. All three variants call the irreversible beta endpoint Delete a Memory Store.